**Treating uploads as the backup copy**

A choir-management app sends rehearsal attendance sheets to Claude, and the developer plans to drop the app's own copies and pull them back from Anthropic when needed. That plan fails, because the Files API doesn't return what was uploaded. An uploaded file's metadata shows `"downloadable": false`, and trying to download it produces a 400 error. The app needs to keep its originals.

Downloads are for files that skills or the code execution tool created, which show `"downloadable": true`. If Claude uses code execution to build an attendance summary, the new file's `file_id` appears in the `bash_code_execution_tool_result` content block of the Messages response. The Python SDK then saves it:

```python
file_content = client.files.download(file_id)

file_content.write_to_file("downloaded_file.txt")
```